Cost per task, rather than token price viewed in isolation, is the measure that Zendesk customers are urged to use when they compare models. The argument follows from Zendesk's own testing, in which Claude Sonnet 4.6 reached decisions in fewer steps. "You have to look at the cost per task" is how it was put by the person making the case, Zendesk's Director of AI/ML, Abhinay Kathuria.